Default GitHub repos for @Claude are resolved first-non-empty along the chain channel agent scope → workspace agent scope → org-level agent, where agent scopes are overlays bound to a Slack surface. An agent scope that sets any repos replaces the parent's list entirely, while one that leaves the field empty inherits that list. The `config-guide` skill of Anthropic's claude-tag-troubleshoot plugin therefore advises setting repos on a channel's agent scope to give that one channel a different repo set.